**Q: I'm new to this. The Claude API keeps mentioning a "federation issuer". What is that thing, actually?**

A federation issuer is your organization's record of an external OIDC identity provider that it trusts. The trust is for the RFC 7523 jwt-bearer grant, the exchange in which a JWT from that provider is presented as an assertion. In the Claude API's beta organization endpoints the record is a `BetaFederationIssuer` object, and its `type` field reads `"federation_issuer"`.

The field to get right is `issuer_url`, which has to match the `iss` claim in the provider's JWTs exactly. An issuer named `github-actions`, for example, looks like this in part:

```json
{
  "issuer_url": "https://token.actions.githubusercontent.com",
  "name": "github-actions",
  "type": "federation_issuer"
}
```